**Per-developer Claude Code output**

Commits made, pull requests created, lines added and removed, sessions held and artifacts created are the basic measures of one developer's work in Claude Code. A Claude Enterprise organization retrieves them per user with a `read:analytics` key from `GET /v1/organizations/analytics/users`. Commits are in `commit_count` and pull requests in `pull_request_count`. Line changes are nested under `lines_of_code` as `added_count` and `removed_count`. Sessions and artifacts are in `distinct_session_count` and `artifacts_created_count`. The object that contains them all is `core_metrics`, found inside `claude_code_metrics`.